A developer running a podcast-transcript agent wants the server to keep serving for half a minute after a stop signal and to cap open connections. Her first draft has a bare `30` for the delay and `1_000` for the cap.

Neither matches the value formats of self-hosted Claude Managed Agents settings. A duration is a number with a unit, such as `30s`, `5m` or `1h`. An integer is plain digits, with no sign, leading zero or underscore. The corrected settings file reads:

```yaml
server:
  shutdown_delay: 30s
  max_connections: 1000
```

Here `server.shutdown_delay` is the time the server keeps serving after a stop signal, and `server.max_connections` limits connections held open at once. Lists have a format rule too: a list is a YAML list in the settings file and a comma-separated string in an environment variable.